Nobody at a solar installer wrote down the old certificate's identifying fingerprint before an upgrade stalled, and Claude's connection to the site-survey server still runs. The administrator sees one unexplained entry and wonders whether the forgotten credential explains it.

In a Claude Enterprise MCP tunnel check, an unrecorded certificate authority (CA), old or new, accounts for one certificate only if all three conditions hold:

- A case for an extra CA applies: a replacement failed or is unfinished or a CA was lost, an install that has connected prints nothing or a fingerprint missing from **Certificates**, or you returned to the old CA.
- A running proxy might still serve that CA.
- You have no record of its fingerprint.

When all three are true, the Owner revokes no certificate on the tunnel, contacts the Anthropic account team, and still checks the tokens.